**If my MCP server uses sampling, who gets billed for the tokens? I'm assuming it's me, since my server is the one asking for the text.**

The client pays. Sampling in the Model Context Protocol (MCP) is the mechanism where your server asks the connected MCP client to call a language model like Claude on its behalf. Your server writes the prompt and sends the request, but the client is the party that makes the call to Claude, so the token usage is charged to the client and not to the server. Responsibility moves along with the cost: producing the text becomes the client's job, and your server receives the result and uses it in its response.